**Q: I manage our Slack workspace, and I assumed that with Claude Tag every employee gets a personal Claude bot and decides what it can reach. Is that right?**

That isn't how Claude Tag works. This Slack integration, available on Team and Enterprise plans, runs `@Claude` in your team's channels as your organization's shared identity. When one colleague tags `@Claude` in a thread and another colleague tags it in a different one, both are addressing that same organizational identity. Access is admin-configured, meaning that admins are the ones who set up the access `@Claude` has. For the setup steps, read the Claude Tag documentation on claude.com.